If a user mentioned their company earlier in the conversation and then starts setting up the ip-legal plugin, Claude is to ask before using that detail, and personal information enters the practice profile only once the user has typed or approved it. Prior sessions, user memory and ambient context are not to be used to fill gaps, and personal Claude history, unrelated conversations and the home-directory CLAUDE.md go unread. Typed answers and explicitly shared documents are the inputs under the "Fresh professional profile" rule of the `cold-start-interview` skill in anthropics/claude-for-legal.